Effort, the setting for how many tokens Claude spends (`output_config.effort` in the Messages API), shapes two things during tool use: the tool calls and the explanations around them. Lower levels tend to make fewer calls, combine multiple operations into fewer calls, go straight to action without preamble and confirm completion tersely. Higher levels might make more calls, explain the plan before acting, provide detailed summaries of changes and include more comprehensive code comments. These are tendencies, not guarantees.